The same identifier line works in one configuration and gets rejected in another, which puzzles a developer at a ski-resort booking company. The first configuration targets the Claude API directly, and the second was copied from it for a deployment through a cloud.

The line is `organization_id`, and the Anthropic Terraform provider (`anthropics/anthropic`, in beta) treats it differently depending on the `platform` argument:

- On the Claude API, `organization_id` is required.
- With `platform = "aws"` (Claude Platform on AWS), it is refused.
- With `platform = "google_cloud"` (Claude Models on Google Cloud, Anthropic managed), it is refused as well.
- With `platform = "bedrock"` (Claude Managed Agents on Amazon Bedrock), it is left out.

The developer keeps `organization_id = var.organization_id` in the Claude API configuration and deletes it from the provider block of any configuration aimed at one of the three cloud targets.